A fundraising officer suspects that AI help only makes proposals arrive faster, and she wants to know whether it changes how the writer's hours are spent. David-Alexandre Jost, Chief Technology and Innovations Officer of the Epilepsy Foundation, addressed this when he described writing the Foundation's AWS Imagine grant submission with Claude in a single day. He told Anthropic that the value was not only speed. In his words, "It meant the day went into shaping a strong story about Sage rather than staring at a blank page." Sage is the Foundation's Claude-powered epilepsy assistant. Jost also said that the experience held a lot of lessons, and that he was taking them back to the Foundation's core and development teams so that more staff could work this way.